Copying the Common Weakness Enumeration (CWE) for research, development or commercial purposes is authorized on a condition: the copy must reproduce both MITRE's copyright designation and the license itself. That license, granted by The MITRE Corporation, is non-exclusive and royalty-free, and any organization or individual may use CWE freely for those purposes. These provisions come from the CWE Terms of Use, which the Claude Security plugin for Claude Code reproduces in its third-party notices, as the terms require.